**Q: Can I change Claude Code settings with `/config` when I'm connected through Remote Control? I don't know which settings are allowed.**

Yes from the Claude mobile app, and the command can tell you what's available. Remote Control connects the app or claude.ai/code to a Claude Code session on your machine, and `/config` acts differently on each:

- **Mobile app, no argument:** `/config` lists the keys you can set.
- **Mobile app, with an argument:** pass `key=value` after `/config` to set that setting.
- **Web:** `/config` opens **Settings > Code** instead.

On a phone, run `/config` by itself first to see the settable keys, then send it again with the key and value you want.